**Q: My Cyber Verification Program application got turned down. Am I locked out of Claude for security work now, and can I try again?**

You aren't locked out. If Anthropic doesn't approve your Cyber Verification Program (CVP) application, you can keep using the generally available Claude models, along with any CVP tier you did get approved for.

You can reapply after seven days. That is the best option if something has changed or you can provide stronger evidence for your application. Before resubmitting, check two things: that you're applying from the right account, and that you completed the right kind of verification. Business verification is for applying on behalf of an organization, and individual verification is for applying for yourself.